During a cost cleanup, someone disabled key versions that looked unused in a trivia-quiz publisher's Google Cloud project. Days later a developer tries to connect one of those keys to Claude Platform, and the check fails even though Anthropic's service account has its grant.

A customer-managed encryption key (CMEK) in Google Cloud KMS has two requirements on the key beyond that grant. Its primary version must be enabled, so a disabled or destroyed primary version fails verification. The key must also carry the organization label, whose value is the Anthropic organization ID written in lowercase. The developer finds the label correct and the primary version disabled. She enables that version and clicks **Verify** in the Claude Console again.